**Where do I cap the advisor's token output on a Claude Managed Agents agent? I can't find the field.**

There isn't one. In Managed Agents (beta, header `managed-agents-2026-04-01`), the advisor is a model that the session's primary thread consults mid-turn, and its enabled setting holds exactly two fields, `type` and `model`. It goes in the agent's `multiagent` block and stays disabled until you enable it:

```json
{
  "multiagent": {
    "type": "multiagent_20261001",
    "advisor": { "type": "enabled", "model": "claude-opus-5-6" }
  }
}
```

You may be thinking of the advisor server tool on the Messages API. The Managed Agents `advisor` setting differs from it and has no `max_tokens`, `max_uses` or `caching` fields. On Amazon Bedrock, advisor models and the `multiagent_20261001` type aren't available.